To work out when Claude wants a Wolfram Alpha lookup, a freelance programmer has been scanning the reply text for phrases like "let me check". The API response already carries this information in structured form. The Claude Cookbook recipe "Using the Wolfram Alpha LLM API as a tool with Claude" (April 3, 2024) reads `stop_reason`, the field that says why the response ended. With the Anthropic Python SDK, where `message` is the result of `client.messages.create`:

```python
if message.stop_reason == "tool_use":
    tool_use = next(block for block in message.content if block.type == "tool_use")
    tool_name = tool_use.name
    tool_input = tool_use.input
```

A stop reason of `"tool_use"` signals a tool call. The `next(...)` expression picks the first content block of type `tool_use`, skipping any text block before it. `tool_use.name` says which tool to run, `tool_use.input` holds its arguments, and `tool_use.id` is used later to label the result.